**Q: I heard Rakuten was looking at agents that act more like managers than individual contributors. Did I get that right?**

Yes. As of Anthropic's July 2026 article, Yusuke Kaji, Rakuten's General Manager of AI for Business, was exploring agents that "coordinate or organize, more like a manager." The aim was alignment between people, with agents holding the nuance that usually gets lost between team members. The manager comparison described a function and did not mean Rakuten viewed agents as staff. Kaji said: "We do not see AI agents as future colleagues or competitors. They are systems around us."